**Suppose someone misuses our Claude integration on Amazon Bedrock and we need to look into it afterward. What should already be in place?**

Have logging turned on beforehand. Amazon Bedrock offers an invocation logging service that lets you record the prompts and completions associated with your usage. Anthropic recommends logging your activity on at least a 30-day rolling basis, both to understand that activity and to investigate any potential misuse. Treat 30 days as the minimum window.

Enabling the service does not give AWS or Anthropic any access to your content. AWS covers the service at https://docs.aws.amazon.com/bedrock/latest/userguide/model-invocation-logging.html.